**Q: I learn best by reading working code. Has Anthropic published anything complete that summarizes contracts with Claude?**

Yes. Open the summarization recipe in the Claude Cookbook at https://platform.claude.com/cookbook/capabilities-summarization-guide. It contains a fully implemented, code-based example of using Claude to summarize contracts. The same recipe is worth keeping open if you later need to search across many documents, because it includes a section on summary indexed documents with its own code example. That technique is an advanced kind of retrieval-augmented generation (RAG): Claude first summarizes each document in a collection and then ranks the summaries by relevance to a query.